On Thursday, an account manager at a packaging supplier meets a long-standing client. He needs two different documents: a briefing that his own colleagues can read beforehand, and an agenda fit to send to the client. The background is spread through his company's Notion pages, and he is short of time.

Notion Memory, a plugin in the Claude marketplace, includes a skill for meeting preparation called notion-meeting-intelligence. As the plugin's listing describes it, the skill first gathers context from Notion and then enriches that context with Claude research. From this material it creates both an internal pre-read, meaning the briefing for one's own side, and an external agenda. Both documents are saved to Notion. That matches his two audiences: colleagues get the pre-read and the client gets the agenda. Adding the Notion Memory plugin to Claude makes the skill available.